**Q: How do I launch the "Ship Your First Managed Agent" dashboard, and where does the agent find the log?**

Start the dashboard with this command:

```
streamlit run app.py
```

It is the on-call dashboard for the fictional e-commerce stack in this workshop, which is part of Anthropic's anthropics/cwc-workshops repository and teaches Claude Managed Agents. The dashboard's chat panel shows which of the workshop's four parts are on, so you can see your progress there.

The log is mounted inside the agent's container at this path:

```
/mnt/session/uploads/app.log
```

Both details appear among the useful facts in the workshop's `AGENTS.md`, the notes file written for the coding agent that builds each part.